Catching tool errors, rewriting tool results and retrying a turn with different parameters may sound like jobs that require a hand-written loop around the Claude API. They are covered by the SDK's automated loop, because on every pass your code receives Claude's assistant message first, while the tools it requests have not yet run. The component that yields the message at that point is the tool runner (beta). Gating calls on a person's approval is different: prefer a manual loop for that.